**QA test plan: failed linking paths**

**Feature under test:** an app's integration with Claude Platform OAuth linked billing (beta), which connects a customer's Claude organization to one of the app's user profiles. Approval requires the Admin or Billing role in the organization being linked.

| # | Setup | Expected result |
| --- | --- | --- |
| 1 | Tester has neither Admin nor Billing in any organization | No organization is offered; the button back to the app yields `error=access_denied` plus `state` |
| 2 | App is live, and the tester's only organization owns it | Same as case 1 |
| 3 | Tester's only organizations are of a kind that can't link | Same as case 1 |
| 4 | Sent profile is linked to an organization the tester can't approve for | `access_denied`, or `user_profile_already_linked` instead |
| 5 | **Who can link** reads "only" after the developer's organization name | `access_denied`; nobody can link |
| 6 | App isn't live, and the tester isn't on **Test users** | `access_denied` after clicking back to the app |

**Resetting cases 5 and 6.** These two are the developer's to fix and the first to check in a real failure. For case 5, choose **Any Claude user** on the **Settings** tab and click **Save changes**. For case 6, add the tester as a test user or publish the app.

**Retry check.** After each `access_denied`, verify that the app creates a new pushed authorization request, the request that starts an approval, and sends the tester to approve with it.

**Conflict check.** The pushed authorization request succeeds even when `user_profile_already_linked` follows, so no early assertion can catch it. Exercise both arrival points: the redirect URI, carrying the error and `state`, and the token endpoint's code exchange, which returns it when the connection was made after the approval.